# Configuration review: gateway connection keys for Claude Desktop on 3P

An administrator submitted these managed-configuration values for Claude Desktop on 3P (the desktop app in third-party mode). The deployment also sets `inferenceGatewayOidc`, the key labelled "Gateway SSO IdP (OIDC)".

```text
inferenceProvider: "gateway"
inferenceCredentialKind: "interactive"
inferenceSessionLifetimeSec: 0
```

**Line 1: approved.** `gateway` is a valid backend for `inferenceProvider`, alongside `anthropic`, `anthropicAws`, `bedrock`, `mantle`, `vertex`, `anthropicGoogleCloud` and `foundry`. This enum dates from version 1.2581.0, and setting it also switches on third-party mode.

**Line 2: works, but deprecated.** `inferenceCredentialKind` ("Credential kind", since 1.8555.0) picks where the credential comes from: `static`, `helper-script`, `interactive`, `vendor-profile`, `workforce` or `external-idp`. Once it has a value, the app uses that source alone and does not fall back to another. For the gateway provider, pairing `"interactive"` with `inferenceGatewayOidc` is deprecated in favor of `"external-idp"`. Nothing breaks today, since the app reads the old pairing as `"external-idp"` and no end date has been set. Change the value only after every desktop in the fleet runs a release that reads `"external-idp"`.

**Line 3: must change.** `inferenceSessionLifetimeSec` ("Sign-in session lifetime", since 1.14271.0) takes an integer of 1 or more, so `0` is out of range. The number states how many seconds the identity provider keeps a sign-in valid, and the app displays a re-authenticate banner ahead of that point. If the identity provider's sign-ins last eight hours, the value is 28800.

Revised values, for a fleet that is fully on a release that reads the new credential kind:

```text
inferenceProvider: "gateway"
inferenceCredentialKind: "external-idp"
inferenceSessionLifetimeSec: 28800
```